The Anthropic and Accenture guide "Deploying AI from pilot to production," introduced on September 14, 2026, defines the job an AI will do in four parts: the user, the task, the output, and a measurable quality threshold. The guide also shares a lightweight total cost of ownership model to build before the pilot.